**Calling Create Federation Issuer with curl**

Create Federation Issuer, `POST /v1/organizations/federation_issuers` in the Claude API, registers an OIDC issuer for workload identity federation. This curl command registers GitHub Actions:

```bash
curl https://api.anthropic.com/v1/organizations/federation_issuers \
    -H 'Content-Type: application/json' \
    -H 'anthropic-version: 2026-10-21' \
    -H "Authorization: Bearer $ANTHROPIC_API_KEY" \
    -d '{
          "issuer_url": "https://token.actions.githubusercontent.com",
          "name": "github-actions"
        }'
```

The variable name `ANTHROPIC_API_KEY` can mislead. Its value here has to be an OAuth access token carrying the `org:admin` scope, since the endpoint does not accept Admin API keys.